A game studio has an agent triage thousands of crash logs overnight. One failure code keeps appearing in the morning report, and the engineers argue over whether the job's own logic or an outside service is to blame.

The code is `program_error`, a value of `result.error.type` on `workflow_run.status_ended`. It belongs to dynamic workflows in Claude Managed Agents (beta, `managed-agents-2026-04-01`), where an agent starts a workflow run whose pieces execute on separate threads. The value can't settle the argument. A run gets it in three cases: the workflow's code failed, the workflow let a failure on one of its threads (or in creating one) end the run, or it broke a workflow rule that is not a limit.

A failing dependency, such as the model, an MCP server or credentials, can arrive through the second case. Such failures appear as `session.error` on the failing thread's stream, which is where the engineers should look.